Fixing a bug in the Anthropic SDK for Python, Aisha, a site reliability engineer, changes which error a failing call raises. She reasons that the old error was simply wrong, so users need no announcement, and she asks a colleague whether she can let it pass silently.

The CLAUDE.md contributor guide in `anthropics/anthropic-sdk-python` says she cannot. User-visible changes get a changelog note, even when they fix a bug, and the guide names a different exception type as one such change. Her fix alters what users see, so it qualifies.

Two other rules in the guide shape how she proceeds. Release-please rewrites `CHANGELOG.md` in each release PR, so a manual edit there is overwritten or conflicts. Changelog sections also drop untyped subjects, so her commit carries a Conventional Commits prefix with a scope, such as `fix(client):`.